Claude Opus 5.6 (`claude-opus-5-6`) and Claude Fable 5.2 (`claude-fable-5-2`) come with a check to make before selection on Claude Platform. If an organization uses zero data retention, it should review Anthropic's data retention requirements before choosing either model. The check matters even though Claude Opus 5.6 is the model recommended as the starting point for most workloads.